Amara, a technical writer, is preparing an onboarding guide for engineers new to systems where several AI agents cooperate. She needs a short, reliable map of the usual ways such systems are organized.

Anthropic's article "Building multi-agent systems: When and how to use them" says most multi-agent architectures follow one of five coordination patterns:

1. Generator-verifier
2. Orchestrator-subagent
3. Agent teams
4. Message bus
5. Shared state

They differ in how agents coordinate. A generator and verifier loop until output is accepted; a lead agent delegates bounded tasks to subagents; a coordinator assigns work to persistent teammates; agents publish and subscribe through a router; or agents read and write a common store with no central coordinator. The article says "most," not all, so Amara presents the five as the common cases and gives each one a heading in her guide.